**I assumed every tweak to our Claude design system has to go through a prompt. Is that true even for changing one color value?**

No, small edits are made by hand. A design system in Claude (beta on Pro, Max, Ultra, Team and Enterprise plans) is a page that holds your brand's colors, type and components, and on it you can directly edit the overview text, token values such as that color, notes, fonts and assets. Values, overview text and notes save as you go. Larger changes do go through Claude: to add a theme or change a component's code, ask in the conversation beside the page.